**Bundled skills in Claude Code**

Bundled skills are prompt-based playbooks that come included with Claude Code. Examples include `/batch`, `/code-review`, `/debug`, and `/loop`. A bundled skill hands Claude a detailed prompt and leaves the orchestration of the work to Claude, so it can spawn agents, read files, and adapt to your codebase. Built-in commands such as `/clear` work differently, because they execute fixed logic.